**Q: What is in the anthropics/anthropic-sdk-typescript repo? Is it all machine-generated?**

The anthropics/anthropic-sdk-typescript repository holds the official TypeScript SDK for the Claude API, published as `@anthropic-ai/sdk`. It is a mix of two kinds of code. Generated code forms the base, and hand-written helpers, streams, tool runners, credentials and middleware sit on top of it.

The repository also contains five platform clients, in directories that follow the pattern `packages/{aws,bedrock,foundry,google-cloud,vertex}-sdk`. That expands to `packages/aws-sdk`, `packages/bedrock-sdk`, `packages/foundry-sdk`, `packages/google-cloud-sdk` and `packages/vertex-sdk`. Although they share the repository with the main SDK, these platform clients are released as separate packages.